Files written under `/mnt/memory/<store-name>/` by a Claude Managed Agents agent are persisted back to the memory store mounted there. A memory store (public beta) is a collection of text documents that persists across sessions. Such writes produce memory versions, the immutable `memver_...` snapshots recorded per mutation, just as host-side `memories.update` calls do. Timing differs on self-hosted sandboxes: the worker reconciles a local copy with the store on an interval, so other sessions see a write only after that sync.